**Choose a different folder: unlocking an imported project's folder**

**Choose a different folder** is the option that makes an imported project's folder readable in Chat in Claude Desktop on third-party (3P).

1. Open the imported project's page and click **Add** next to **Folder**. Select **Choose a folder** if the menu shows it.
2. Under **Recent**, the project's folder is dimmed and can't be selected. Note the path under its name.
3. Select **Choose a different folder**, go to that path in the dialog, and pick the folder.
4. Start a new conversation in the project. Claude can read the folder's files in that conversation.